A developer who wants to alter the tools partway through a conversation with Claude Mythos 5.2 or Claude Fable 5.2 on Amazon Bedrock has no documented support to build on. The feature, called mid-conversation tool changes, has no entry in Anthropic's docs for these models on Bedrock. A second feature is absent from the docs for the same models and platform, and a Bedrock integration should likewise be planned without it: fallback credit.